**An annotated shell snippet: selecting and running the eval report builder**

Three lines of shell turn the results of a `/claude-api build-eval` run into an HTML report:

```bash
R="<base directory>/shared/evals/report"
B="$R/build-report.mjs"; [ -f "$B" ] || B="$R/build-report-lite.mjs"
node "$B" .claude/hillclimb/<flow>/
```

**Line 1** locates the builders. Substitute for `<base directory>` the path that the claude-api skill displayed as "Base directory for this skill" at load time.

**Line 2** prefers the full builder, `build-report.mjs`. The `[ -f "$B" ]` test looks for that file, and when it is absent `B` is reassigned to `build-report-lite.mjs`. The same snippet therefore yields either the full viewer or the lite report, depending on what is on disk.

**Line 3** runs the chosen builder under Node, with the eval's flow directory as its argument.

Which builder ran decides how much inspection follows. After a lite build, two things need looking at: whether the header reports the expected variant and case counts, and whether each per-variant column contains numbers instead of blanks. Checks on the Summary chart, the diff drawers, the Transcripts tab and the Eval table concern the full viewer.

The full builder has a second mode:

```
build-report.mjs <flow> --check
```

With `--check`, it lints the traces and renders nothing. Traces are the records of each run that the runner's trace writer emits, and the lint tests whether they are in the right format. That makes the flag useful after editing the trace writer. Once the format is corrected, run the three lines again to rebuild `report.html`.